**The inputs to an `auto` decision**

`auto` is the Claude Managed Agents permission policy that has the server evaluate tool calls one at a time. The evaluation takes in more than the tool's name: it also considers the input of that particular call and the session's content up to that point. Neither stays fixed over a session, so no tool has a standing verdict under `auto`. A `bash` call may run early on, while a later `bash` call is denied as high-risk or paused for the client's approval.